Copying source files into chat messages has become tedious for a developer who maintains a restaurant booking site and wants an agent to work on the whole codebase. Claude Managed Agents can mount the GitHub repository into the session. In the Python SDK, `client.beta.sessions.create` accepts a `resources` list, and an entry of type `github_repository` describes the mount. The `url` field identifies the repository, `mount_path` says where it appears, `authorization_token` carries the GitHub token, and `checkout` picks the branch, here `main`. The code assumes that `agent` and `environment` were already created, and it reads the token from an environment variable.

```python
import os

session = client.beta.sessions.create(
    agent={"type": "agent", "id": agent.id, "version": agent.version},
    environment_id=environment.id,
    async_tools={"type": "enabled"},
    resources=[{
        "type": "github_repository",
        "url": "https://github.com/owner/repo",
        "mount_path": "/workspace/repo",
        "authorization_token": os.environ["GITHUB_TOKEN"],
        "checkout": {"type": "branch", "name": "main"},
    }],
)
```